Twelve proposals for AI projects sit on the desk of a portfolio manager at a pharmaceutical company, and he can fund only a few as first trials. He needs a rule for sorting them. Anthropic's "Enterprise AI Transformation Guide for Life Sciences" says AI adoption in life sciences starts with pilots, or limited first projects, aligned to both business objectives and scientific priorities, so a proposal that serves only one of the two falls short. The guide states the goal as finding where AI delivers the most value while keeping risk to patient safety and compliance low. In practice, the manager can check each proposal for its business fit, its scientific fit, the value it offers, and the risk it carries for patient safety and compliance.